**Q: Am I right that Zoom RTMS heartbeats have to be answered on both WebSockets, not only on signaling?**

Yes. Zoom RTMS uses a signaling WebSocket for control and a media WebSocket for data, and the server sends its heartbeat, KEEP_ALIVE_REQ (`msg_type` 12), on both. The client replies on whichever socket received the request, using KEEP_ALIVE_RESP (`msg_type` 13) and echoing the request's `timestamp`. In the Zoom plugin's manual RTMS example (anthropics/knowledge-work-plugins), both message handlers contain this case. The media handler's version is:

```javascript
case 12:  // KEEP_ALIVE_REQ
  const mediaWs = mediaConnections.get(streamId);
  if (mediaWs) {
    mediaWs.send(JSON.stringify({
      msg_type: 13,               // KEEP_ALIVE_RESP
      timestamp: msg.timestamp
    }));
  }
  break;
```

The signaling handler does the same through `signalingConnections`.